**One default number does not fit every agent**

Two agents, one that triages short bug reports and one that migrates large codebases, have very different spreads of task length, so copying a token allowance from one to the other ignores what each needs. Each should be sized from its own measured per-task spend, beginning at the 99th percentile and adjusted in either direction once Claude's behavior under that allowance has been checked. In the Claude Messages API, the resulting figure goes into `task_budget.total`, part of the task budgets beta that requires the `task-budgets-2026-03-13` header and a supported model.